To get an AI-powered app without writing the code yourself, Anthropic's July 25, 2025 instructions call for two steps in the Claude app: turn on the interactive artifact capability and describe the app you want. Claude produces the code, and your feedback lets it debug and improve what it wrote. Apps built through this back-and-forth are Claude-powered artifacts.